An esports league's developer is filling in a dependency sheet for a tool that labels the league's claude.ai projects by tournament. Two cells are empty: the release status of the feature and any special header value.

The feature is project tags for claude.ai projects. Its status is beta, and its beta header is:

```
ce-project-tags-2026-10-09
```

The value has to be copied exactly, including the date at the end. The sheet can also note two other inputs for project tag requests: an Admin API key, with a separate key for each Claude organization linked under a parent organization, and the ID of the project to tag.